# How to read Claude API errors about `"disabled"` and `"between_tools"`

The Claude API has two thinking types that turn off thinking, a model's reasoning before it responds: `"disabled"` and `"between_tools"`. Errors about them arrive as 400 responses of type `invalid_request_error`. Work through one in two steps.

**Step 1: translate the wording.** The phrase "thinking is disabled" applies to `"between_tools"` as well as to `"disabled"`. The phrase "enable thinking" refers to adaptive thinking, which you get by sending `{"type": "adaptive"}` or no `thinking` parameter.

**Step 2: match the message.**

If it reads as follows, the model cannot stop thinking:

```text
"thinking.type.disabled" is not supported for this model. Use "thinking.type.adaptive" and to minimize thinking, set "output_config.effort" to "low".
```

An always-thinking model gives the same reply to `"between_tools"`, naming that type instead. Omit `thinking` and lower effort, or pick a model that can turn thinking off.

The next message comes from sending `"disabled"` to Claude Sonnet 5.5:

```text
To turn thinking off on this model, send "thinking": {"type": "between_tools"} instead of {"type": "disabled"}. The model does not think before responding. The short updates it writes between tool calls come back as thinking blocks.
```

Resend with `{"type": "between_tools"}` and an effort of `high` or lower.

The third message means that `"between_tools"` went to a model other than Claude Sonnet 5.5, the only one that accepts it:

```text
"thinking.type.between_tools" is not supported for this model.
```

Replace the type with one that the model accepts. On Claude Sonnet 5.6, which always thinks, this message continues with the advice about `"thinking.type.adaptive"` and `"low"` effort.